Dev pays for Claude Pro and uses the chat every day to plan a side project. Now he wants his script to call Claude programmatically, and he figures that his monthly subscription already covers those requests.

His subscription covers the chat, not the script. The Claude Pro plan is a paid plan for the Claude chat experience, and it does not include API usage through the Claude Console. To have both the enhanced Claude features of Pro and the Claude API, Dev keeps his Pro subscription and also sets up Console access, where he pays for API usage separately. When he budgets for the project, he should count two costs: the Pro subscription and whatever API usage his script generates.